**Why a teammate retried sooner than expected**

A failed API request normally leaves a teammate waiting out a retry delay, but that wait can be cut short. If the lead or a fellow teammate sends it a message during the wait, it wakes up and makes the attempt right away. The behavior applies to teammates running in in-process mode in Claude Code agent teams, the experimental feature where a lead session coordinates several independent Claude Code instances that message each other directly.